**Joining, starting and leaving a Zoom meeting from Windows code**

Joining a meeting with the Zoom Meeting SDK for Windows takes a `JoinParam&` passed to `Join`, whereas starting one takes a `StartParam&` passed to `Start`. Leaving uses `Leave` with a `LeaveMeetingCmd`, and the meeting callback, an `IMeetingServiceEvent*`, is set with `SetEvent`. All four calls give back an `SDKError`. For status, there is `GetMeetingStatus()` with its `MeetingStatus` result; for meeting info, `GetMeetingInfo()` with an `IMeetingInfo*`. The Zoom plugin in Anthropic's knowledge-work-plugins repository places these methods on `IMeetingService`.